Whatever an agent saves under `/mnt/session/outputs/` in its sandbox can be brought out of a Claude Managed Agents (beta) session by file ID. To learn those IDs, the client first requests the files belonging to the session, and that request must carry the `managed-agents-2026-04-01` beta header for the filter. The filter is the Files API's `scope_id` parameter, set to the session ID, as in this Python example:

```python
files = client.beta.files.list(scope_id=session.id, betas=["managed-agents-2026-04-01"])
for file in files:
    print(file.id, file.filename)
```